**`mcp.run()` and stdio**

`mcp.run()` in the MCP Python SDK starts an MCP server over stdio, short for standard input and output:

```python
from mcp.server import MCPServer

mcp = MCPServer("rooms")

if __name__ == "__main__":
    mcp.run()
```

With stdio, an app such as Claude Code launches the server as a program on the same computer. The app writes its messages to the server's standard input, and the server replies on its standard output.